**`PostToolUseHookInput`**

`PostToolUseHookInput` is the input type for the `PostToolUse` hook event in the TypeScript Agent SDK. On top of `BaseHookInput`, it has `hook_event_name: "PostToolUse"`, `tool_name`, `tool_input`, `tool_response` and `tool_use_id`. Both `tool_input` and `tool_response` are typed `unknown`. Two fields are optional: the number `duration_ms`, and `mcp_server`, which is present for MCP server tools on Agent SDK v0.3.274 or later.

```typescript
type PostToolUseHookInput = BaseHookInput & {
  hook_event_name: "PostToolUse";
  tool_name: string;
  tool_input: unknown;
  tool_response: unknown;
  tool_use_id: string;
  duration_ms?: number;
  mcp_server?: McpServerProvenance;
};
```